`ANTHROPIC_WORK_SECRET` holds the per-session credential for a container in a Claude Managed Agents self-hosted environment. Its value is `work.secret`, a field on the work item claimed from Anthropic's work queue. The worker running inside the container uses this credential, and that includes authenticating for any memory stores attached to the session. Two handling rules apply: inject it only into the sandbox serving that particular session, and never write it to logs.